**Q: Ugh, everything was fine this morning, then I turned on telemetry and now Claude Code just sits there and won't respond. Is there a known way out?**

The troubleshooting guide in Anthropic's claude-code-monitoring-guide repository has an entry for Claude Code becoming unresponsive after telemetry is enabled, and it suggests three steps. Start with a clean installation of the npm package:

```bash
npm uninstall -g @anthropic-ai/claude-code
npm install -g @anthropic-ai/claude-code
```

Next, clear the Claude Code cache and config by removing their directory:

```bash
rm -rf ~/.config/claude-code/
```

That command deletes the whole `~/.config/claude-code/` directory. The third step is to restart Claude Code with a fresh configuration.